With one week left, the founder of a small landscaping firm has spent most of his hours on staff biographies because he enjoys describing his team. The grant-rfp-writer skill in Anthropic's Small Business plugin treats the evaluation part of a solicitation as the scoring rubric, published, and says to treat it as instruction. Writing effort follows the point values. Its drafting reference gives this sample weighting:

```
Technical approach       40 pts
Past performance         30 pts
Key personnel            20 pts
Price                    10 pts
```

Under criteria like these, the founder's biographies serve a 20-point item while technical approach and past performance are worth more. The reference says small organizations routinely write the part they find most interesting rather than the one worth the most points, and then lose by a margin the reallocation would have covered.